**Compliance API retrieval of local Cowork sessions in HIPAA-enabled organizations**

The Compliance API can return Claude Cowork sessions that ran on members' computers in organizations that have both enabled HIPAA and turned on the Compliance API. Under those two conditions, Anthropic captures the local sessions so that the organization can retrieve them. The API returns sessions from the most recent 30 days. When the organization's retention period is shorter than 30 days, it returns sessions from that shorter period.